`explanation` and `perf` are two separate maps on a `RepResult`, the record of one repetition of a variant on a case in hillclimb state schema v2 (claude-api skill eval reports). `explanation` is keyed by metric id and holds the judge's rationale as a string. `perf` is keyed by perf field id and holds runtime numbers. Both are optional.

```json
{
  "scores": { "clarity": 6 },
  "explanation": { "clarity": "Accurate, but the main point arrives late." },
  "perf": { "latency_s": 4.2, "out_tokens": 380 }
}
```